A developer who wants to start a new session through the Claude platform's beta Sessions API sends a `POST` request, and one who wants a list of sessions sends a `GET` request. Both go to the same address, `/v1/sessions`. The API reference calls the first operation Create Session and the second List Sessions.

```
POST /v1/sessions
GET /v1/sessions
```